A program manager has changed assignments. She now talks daily with people she barely knew before, and her previous project has wrapped up. The memory-management skill in Anthropic's productivity plugin adjusts to such changes through promotion and demotion between two tiers: `CLAUDE.md`, the short working-memory file checked first, and the `memory/` directory, the full storage. Claude is told to promote a term or person to `CLAUDE.md` when it is used frequently or is part of active work, which fits her new daily contacts. It is told to demote an item so that it sits in `memory/` only when a project is completed, a person is no longer a frequent contact, or a term is rarely used, which fits her finished project. The skill says this keeps `CLAUDE.md` fresh and relevant.